**Can only one kind of review file go to my bucket?**

A team that wants a workspace's Transcripts in its own cloud bucket also gets that workspace's Safety Cases in the same place, and the reverse holds too. No option picks just one of them. Before selecting a bucket for the workspace, confirm that it is able to receive both kinds. This pairing is part of customer-owned storage in Enterprise Frontier Safeguards (EFS), a beta feature from Anthropic.